**Getting invoices and expenses from Zoho Books**

For work with invoices and expenses in Zoho Books, one Claude marketplace listing shows a get tool and a list tool for invoices, along with a get tool for expenses. The invoice pair is `get_invoice` and `list_invoices`, while the expense tool is `get_expense`. All three belong to the Zoho Books plugin on claude.com, whose page advises using plugins only from trusted developers.